**Giving long streams more time when the Claude apps gateway shuts down**

Long streams may need more than the default 25 seconds to finish when a Claude apps gateway replica is stopped. On Kubernetes or Amazon ECS, extending that time takes two changes made together. One belongs to the orchestrator: a longer `stopTimeout` on Amazon ECS or `terminationGracePeriodSeconds` on Kubernetes, exceeding the drain by 5 seconds or more. The other is the gateway's own drain window, available from v2.1.274 and set on its container in positive whole milliseconds:

```text
CLAUDE_GATEWAY_DRAIN_TIMEOUT_MS=110000
```